Ravi administers systems for a retail chain. His finance assistant already has its own narrow set of services in the Claude Tag gateway sample, and he is about to add a company-wide rule. He worries the broad rule will overwrite the narrow one.

It will not, because anthropics/claude-tag-wif-gateway-sample applies its mappings in a fixed order of precedence:

1. Exact pins under `principals`, which match one agent's full token subject.
2. The `organization_principals` entry, which matches the organization's subject prefix.
3. `channel_principals`, which matches the token's `slack_channel_id` claim.

Since exact pins take precedence over the organization entry, a pinned agent keeps its own services. Ravi's finance agent stays as configured, while unpinned agents in his organization get the organization entry's access. The organization entry in turn takes precedence over any channel mapping in `config.yaml`.